Security investigations carried out through natural conversation are what one platform in the Powered by Claude directory on claude.com says it enables. Its listing attributes this to a centralized security data lake that unifies CNAPP and XDR, and it describes the product as a Claude-powered AI security assistant. The company, tagged Cybersecurity and Data and analytics, is Uptycs.